An artifact link in a Claude data export opens only for someone signed in with an active Claude account that has access to the artifact. If the artifact is no longer available, the link won't open. To hold a personal copy, the user opens the artifact and then exports or downloads it, where that option is available. Such a copy may not include the artifact's saved data.